A failure report that shows nothing except an exit code is what a Claude Code self-hosted runner produces once a wrapper script has redirected one particular stream; sessions keep running in that setup. Left attached, the stream gives more detail: after a non-zero exit from the wrapper or the child, its final lines go to the runner's log and to the session, where the user can read them. That stream is stderr. Because of who sees it, keep secrets out of it and take `set -x` out of the wrapper before deploying. Self-hosted environments are in public beta on Team and Enterprise plans.